Monday's to-do list for Hana, technical lead at a small tutoring startup, has two items. Her app's requests to a language model need to go through Amazon's service, and Saturday's outage on the live site still has no explanation. Both jobs appear in the listing for AWS Startup Advisor, a plugin in the Claude marketplace on claude.com. For the first, the listing says the plugin can "move your model calls to Amazon Bedrock," model calls being the requests an application sends to an AI model. For the second, it says the plugin can "investigate production incidents," which are problems in the system that real users depend on, like Hana's outage. Since the listing presents the plugin as an AWS Startups Solutions Architect in the coding assistant, that is where Hana would bring both tasks.